Forty guest questions go through a ski resort's Claude-powered chatbot each Friday, and the replies land in a spreadsheet. The developer reads a handful, leaves most rows untouched, and cannot say whether last week's prompt edit helped.

The spreadsheet covers two of the three parts of an eval: input examples and a way to run the app on them. The third part, grading, is missing. In an eval of a Claude-powered app, each input needs a grade, produced by a grader that turns the app's output for that input into a score or a pass/fail result. A question about which lift opens first has an answer from a fixed set, so code can mark it pass or fail. A request for advice on planning the day is open-ended and suits a judge. All forty rows then carry a result.